Order matters when an export job decides the fate of a tool-generated file or artifact version that Anthropic's Compliance API answered with 404. The job fetches the originating chat and stops at the first true condition:

1. Deletion is evident from a populated `deleted_at` or a `claude_chat_deleted` activity naming the chat: remove the ID from the queue, because the content is gone.
2. The chat lookup returns 404: switch to the chat-not-found fix.
3. The chat is not deleted: look for the `claude_gen_file_...` or `claude_artifact_version_...` ID in the messages' `generated_files` and `artifacts` arrays.

The call that fetches the chat is Get chat messages.